**Stages in Rocket's development, as told in Anthropic's case study**

Rocket (Rocket.new) generates websites from a single prompt using Claude models. Anthropic's case study describes its progress in the following stages.

**Foundation.** Rocket built its platform on Claude Sonnet 4 from the beginning. Its team of 35 engineers concentrated on depth, which meant delivering a complete multi-page website from one prompt.

**Feedback.** Early users validated the focus on depth but exposed a gap. CEO and co-founder Vishal Virani recalled, "The constant feedback was that our solutioning is good, but the designs look outdated."

**A switch considered and rejected.** The team looked at using another model for design generation. Doing so would have sacrificed code quality and comprehensiveness that had taken months to optimize with Claude, so Rocket went deeper into Claude instead.

**Design experiments.** Engineers ran hundreds of experiments on Claude Sonnet 4.5, varying system prompts, context layers and research inputs to obtain high-quality visual output. The case study reports that within weeks Rocket was producing creative, animated, media-rich designs with zero iterations required.

**Revamp feature in progress.** Users who saw the new designs asked whether Rocket could also rework sites they already had. When the case study was written, the team was building a feature in which a user enters a URL, sets constraints, and has the site rebuilt. Example constraints were keeping the SEO intact while redesigning the visuals, or preserving the copy while updating the layout.

**Early exploration.** Rocket was also experimenting with Anthropic's Agent SDK for future capabilities, and those plans were still in early stages. Virani said, "We are using almost everything in the Anthropic system," adding that Rocket does not want users to carry the cognitive load of entering more and more prompts to get a result.